"Can the same tile go on the wall and the floor, and what will it cost at my address?" A homeowner in Georgia redoing her laundry room has too many options open and no way to narrow them.

The Flume plugin for Claude, which finds and prices ceramic and porcelain tile and vinyl flooring for US projects, provides four things that bear on her question. Shortlists cut the options down. Product specs describe each candidate. Information on where each product can go addresses the wall-or-floor question. Instant quotes supply the price, and they are tied to location: Flume offers them to ZIP codes in the contiguous US. Her Georgia ZIP code falls within that area, so she can give it to Claude and ask for an instant quote on the products she prefers.